A solo developer is writing a read-it-later app in Python and wants a button that analyzes whatever article link the reader saved, without writing any download code.

The web fetch tool in the Claude Messages API does the retrieval on the server side. She puts the URL in a user message and lists the tool in `tools`. This Python SDK call uses the basic version with `claude-opus-5-6` and caps fetches at five per turn through `max_uses`:

```python
client = anthropic.Anthropic()

response = client.messages.create(
    model="claude-opus-5-6",
    max_tokens=4096,
    messages=[
        {
            "role": "user",
            "content": "Please analyze the content at https://example.com/article",
        }
    ],
    tools=[{"type": "web_fetch_20250910", "name": "web_fetch", "max_uses": 5}],
)
print(response)
```

For long articles she can swap the entry for `{"type": "web_fetch_20260318", "name": "web_fetch"}`. That version adds dynamic filtering, where Claude can filter the fetched content with code before it reaches the context. Dynamic filtering needs a Claude 4.6 or later model or Claude Mythos Preview, and Azure-hosted Microsoft Foundry deployments lack it.